A second deployment is needed for an architecture firm's drawing-archive tools, and the developer has the first one's Argo CD entry open, unsure whether to edit it or start fresh.

Starting fresh is the right move for a Claude Enterprise MCP tunnel install. Reusing the Application of a tunnel stack that is running replaces that stack. The new Application takes the install's name, as set when the connect token was stored, and its destination is the namespace with that same name.

Chart values go under `helm.valuesObject` inside the `source` block. On Argo CD 3.1 or later, with the **Your own server certificate** option, the certificate part looks like this:

```yaml
source:
  repoURL: oci://us-docker.pkg.dev/anthropic-public-registry/charts/tunnel
  path: .
  targetRevision: <chart-digest>
  helm:
    valuesObject:
      certificates:
        serverCertSecret: tunnel-tls
```

The install's remaining values belong in the same object, and `<chart-digest>` is the digest that the developer verified.